**We route between Claude Haiku 5.5 and Claude Fable 5.2. If I always set `prefix_mismatch_behavior` myself, do I get consistent handling of edited history?**

Yes, in the observations so far. The setting controls what happens when content before a replayed `thinking` block has changed. Claude Haiku 5.5 (observed 2026-10-14) and Claude Fable 5.2 (observed 2026-11-25 on the Claude API) responded alike:

- `"error"` returned a 400.
- `"drop_block"` dropped the thinking blocks with reason `prefix_binding_mismatch`.

The two diverged only with the field unset: Claude Haiku 5.5 recorded `thinking_mismatch_allowed`, while Claude Fable 5.2 returned a 400. One caveat applies to Claude Haiku 5.5: `drop_block` needs `thinking: {"type": "adaptive"}`, because `block_binding` with disabled thinking is itself a 400.